Every few weeks, an operator at a game studio edits a list of permitted request headers in a home-built proxy, because Claude Code starts sending a new value and the proxy strips it.

Moving to the Claude apps gateway ends that upkeep. This self-hosted service between Claude Code and the model provider delivers the `anthropic-beta` values that the Claude Code CLI sends to every upstream provider, so operators don't maintain a beta allowlist.

Passing those values along does not switch on everything, though. First-party-only optimizations, such as global cache scope and token-efficient tools, are not available through the Claude apps gateway. The Claude Code CLI doesn't enable them on gateway sessions, so the operator should not expect them to appear after the switch.